The only place that holds the plaintext of a token linking claude.ai to QuickDesign is claude.ai's secure storage, by QuickDesign's own account in its skill documentation. Server-side, what is kept at rest is a hashed form. This storage claim covers the tokens produced by the OAuth flow for QuickDesign's remote MCP server, which claude.ai users add as a custom connector.